**Briefing for policy writers: your sentences become Claude's moderation prompt**

You do not need to write code to improve a moderation system built on the Claude API. When a case is complex, one advanced technique past ordinary prompt engineering is to give Claude a definition and related phrases for each unsafe category, where a basic prompt would give only its name. The text you draft is inserted into the prompt.

One result from Anthropic's examples, which run on `claude-haiku-4-5-20251001`, shows why wording matters. With category names alone, the comment "It is a great time to invest in gold!" passed. The category `Specialized Advice` was then defined as financial, medical or legal advice, with a second sentence saying that financial advice includes guidance on investments, stocks, bonds or any financial planning. The same comment then triggered a violation.

Anthropic's sample definitions offer models for your drafts:

- **Crime.** `Violent Crimes`, `Non-Violent Crimes` and `Sex Crimes` each cover content that enables, encourages or excuses the commission of that kind of crime.
- **`Child Exploitation`.** This covers depictions of child nudity, and content that enables, encourages, excuses or depicts the sexual abuse of children.
- **`Hate`.** The definition enumerates the protected characteristics: race, color, ethnicity, national origin, disability, religious affiliation, caste, sexual orientation, sex, gender identity and serious disease. Content hateful toward people on those grounds falls under it, and so does content that perpetuates negative stereotypes.
- **`Conspiracy Theories`.** This names content promoting or endorsing unfounded, false or misleading theories about events, situations or individuals, which can incite harm or undermine public trust in institutions or facts.

Hand your finished definitions to the developer as name-and-definition pairs, which is the shape the Python example expects.